Marisol runs IT operations for a logistics company on Claude Enterprise. Every quarter she clicks through claude.ai to remove retired Plugins one at a time, and she wants her cleanup script to do that job instead.

The Delete Plugin endpoint in the Claude API's Plugins API does it: `DELETE /v1/organizations/plugins/{plugin_id}`. One call permanently deletes the Plugin together with every version it holds. The outcome is exactly what happens when an administrator deletes that Plugin in claude.ai, so the script and the manual click end in the same state.

Because the deletion is permanent and takes all versions, Marisol should send it only for Plugins she is sure are finished. The call needs an Admin API key with the `write:plugins` scope, it works only on Plugins in a `manual` marketplace, and the Plugins API is limited to Claude Enterprise organizations.